**I remember Carvana's Claude Tag numbers as 56% fewer alerts and 65% faster answers. Is that right, and what do they measure?**

Those figures are right, and each belongs to a different team. Anthropic's case study on Carvana, the online car retailer, reported that alerts in the retail science team's Slack channel fell by 56% after Claude Tag began resolving the root causes behind them. The 65% figure applies to the wholesale platform team, which got answers 65% faster in its issue and alert triage. The case study attributes that speedup to Claude Tag checking tickets and code itself. Neither number is presented as company-wide: one covers the retail science channel, the other the wholesale platform team.